The multiple identities feature of the `anthropics/anthropic` Terraform provider is how you manage a Claude Console organization alongside a Claude Enterprise organization. The two are separate organizations, so each one gets a provider block of its own. Claude Tag resources belong with the Claude Enterprise block, since the beta Claude Tag API is available only to Claude Enterprise organizations.